A school's IT developer runs a timetable-filling agent with Claude's computer use tool on a model released before Claude Opus 4.7. Her virtual display is 1512x982, and she needs to work out how far to shrink each capture.

Models earlier than Claude Opus 4.7 take images of up to 1,568 pixels on the long edge and approximately 1.15 megapixels overall. One scale factor can satisfy both limits. It is the smallest of three values, where 1.0 prevents enlarging an image that already fits:

```python
import math

def get_scale_factor(width, height):
    return min(
        1.0,
        1568 / max(width, height),
        math.sqrt(1_150_000 / (width * height)),
    )

scale = get_scale_factor(1512, 982)
scaled_width = int(1512 * scale)
scaled_height = int(982 * scale)
```

This Python code applies the same factor to width and height. She resizes to those dimensions before sending, and keeps `scale` to map Claude's coordinates back onto the real screen.